Tom runs Claude for Government across his department and wants his colleague Alicia to share the top-level administration. His old habit was to promote a person to Owner of an organization first, only so that he could give them the wider role afterward.

That detour ended with release 2026.11.19.1 of Claude for Government. On the tenant portal's **Admins** page, a tenant administrator can make any active member a tenant administrator without first making them an Owner. As long as Alicia is an active member, Tom can choose her there directly.

The same release also added a way to add a tenant administrator by email address. That option is available only until single sign-on is connected, so a tenant that has already connected single sign-on can't use it.